While wiring GitHub Actions to deploy a fitness coaching bot, a developer is asked for the repository's ID and the owner's ID. He types the repository and organization names, then doubts that those are the right values.

Names are wrong here. In the Anthropic Terraform provider on the Claude API, an `anthropic_federation_rule` decides which workflow runs can act as a service account. Its `repository_id` and `repository_owner_id` claims take strings that hold numeric IDs. One GitHub CLI command finds both, with the repository's full name substituted for the example:

```bash
gh api repos/example-org/research-agents --jq '.id, .owner.id'
```

The command prints the repository's ID first, then its owner's. He declares `github_repository_id` and `github_repository_owner_id` as string variables, sets them to those numbers, and uses them in the rule's `match` argument:

```hcl
match = {
  claims = {
    repository_id       = var.github_repository_id
    repository_owner_id = var.github_repository_owner_id
    ref                 = "refs/heads/main"
    event_name          = "push"
  }
}
```